**Breakdown-diagnosis without a CMMS connector**

The `breakdown-diagnosis` skill, part of the Claude for Manufacturing plugin in Anthropic's GitHub repository anthropics/claude-plugins-official, treats the absence of a live CMMS connector as its default situation. A CMMS is a plant's computerized maintenance management system. Limble and other CMMS products are added through `custom-connector`, so a plant has no live link until it sets one up. The skill describes itself as the one most affected by that absence. When neither Limble nor any other CMMS connector is available, it reads the plant's maintenance export instead.